**Q: What's on a Project Artifact status page? Same tabs every time?**

The tabs vary. A status page generated by the Project Artifact plugin for Claude includes three core parts: an overview with success criteria, a view of the workstream sequence, and a persistent "next steps" strip.

Four further tabs are optional: background, plan, risks and open questions, and decisions/FAQ. The plugin adds each of these only when there is substantive content to fill it. A project with nothing substantive to record about decisions, for example, would get a page without that tab, so two projects can end up with different sets of tabs.